**Troubleshooting: a streamed Claude request's span lacks timing or reply text**

These entries cover the OpenTelemetry span `anthropic.messages.create`, emitted for Messages API requests by the Anthropic SDK (the SDK span) and by the Claude API (the API span).

**No `gen_ai.response.time_to_first_chunk`.** Look at `gen_ai.request.stream` first. It is `true` for a request sent with `stream: true` and is absent for any other request. The time to first chunk, a `double` in seconds, exists only on a streaming response's spans. It measures up to the stream's first `content_block_delta` event, so it depends on the stream having such an event.

**No prompt and no reply.** Four attributes are content attributes, present only on spans with Full content: `gen_ai.system_instructions` for the `system` prompt, `gen_ai.input.messages` for `messages`, `gen_ai.output.messages` for the response's `content`, and `gen_ai.request.stop_sequences` for `stop_sequences`. If all four are missing, check whether Full content applies to these spans.

**Prompt present, reply missing on the SDK span.** For a stream, the SDK records `gen_ai.output.messages` only when the application reads the stream the way Anthropic's "Tracing a stream" guidance describes. Compare the code that consumes the stream with that guidance.

**Reply missing on the API span.** When a stream fails or the application stops it, the API span carries the reply only if the API had already finished the response.

**The values won't display as structured data.** The system, input and output attributes are JSON strings that need parsing. They follow the OpenTelemetry `SystemInstructions`, `InputMessages` and `OutputMessages` schemas, and the reply is one `assistant` message. The stop sequences are a string array.